**Choosing between ports 587 and 465 for self-hosted Managed Agents email**

Port `587` is the one to use in place of 465 when a self-hosted Claude Managed Agents server is configured to send risk detection email. An operator who enters 465, a port where TLS starts with the very first byte of the connection, gets a settings error. The server log then contains the text `mail.port: 465 is a port for TLS from the first byte`. Putting `587` in the `mail.port` setting and restarting clears that error.